**I'm writing a middleware layer for MCP. Is a single global timeout setting enough?**

It falls short of what the specification recommends. Version 2026-07-28 of the Model Context Protocol (MCP) specification says that SDKs and other middleware SHOULD allow request timeouts to be configured on a per-request basis. Your layer should therefore let a caller choose the timeout for an individual request, for example a longer one for a call that is known to be slow.

The timeout in question is the period a sender waits for a success or error response. Implementations SHOULD set one for every request they send, and when it runs out, the sender SHOULD cancel the request and stop waiting.